Writing a script, running it and checking the result all follow from one user message in the Claude Managed Agents (beta) quickstart, where the agent runs on `claude-opus-5-6`. The sample stream interleaves the agent's text with three tool uses: `write`, then `bash`, then `bash` a second time after the agent says it will verify the output. Actual output is similar, and may not match word for word. The request behind it was for the first 20 Fibonacci numbers, 0 through 4181, saved to `fibonacci.txt`.